Partners at an accounting practice on Claude Enterprise keep sending the in-house developer questions about claude.ai spending, and each one gets answered by hand. One partner wants the priciest engagements ranked, another cares about a single client, and billing wants charges posted against client codes.

All of this fits the Usage and Cost Analytics API's beta reports by project and project tag, where a project tag is a label such as `cost_code` on a claude.ai project. The reports suit four jobs:

- Showing which projects cost the most.
- Pulling the numbers for just one project or one code.
- Charging project work back to a cost center, a client-matter number, or another code.
- Feeding usage and cost per project into the firm's own systems.

The developer can replace the manual answers with a scheduled import into the practice's billing database.